**Q: New to this. Is there a Claude Code hook for when it notifies me, and one for when its reply text is appearing on screen?**

There is one for each. Hooks are handlers that Claude Code runs automatically at certain moments, and each moment is called an event. The `Notification` event fires when Claude Code sends a notification. The `MessageDisplay` event fires while assistant message text is displayed, as it streams in.

`MessageDisplay` is a display-only event, concerned with the text being shown. If what you really want is the moment Claude has finished its response rather than the period while text is streaming, the event for that is `Stop`.